The Parameter Fixation Strategy in the scientific-problem-selection skill of Anthropic's Bio-Research plugin describes two ways that research ideation goes wrong. It holds that most failure modes involve fixing too many parameters, meaning project-defining choices, at the outset: system plus method plus application. The opposite error is excessive breadth. A statement such as "I want to do impactful work in cell engineering" is, by the skill's account, so broad that it causes paralysis.